**Q: So my React Native app's Zoom video session is working nicely, and now I'm wondering about the other end. What am I supposed to do when the user is finished?**

Two things remain, in order: call `leaveSession`, then clean up SDK resources. That is how a React Native Zoom Video SDK integration ends according to the video-sdk skill in the Zoom plugin, a partner-built Claude plugin in Anthropic's knowledge-work-plugins repository. The tail of the skill's call sequence reads:

```text
  -> helper operations
  -> leaveSession
  -> cleanup
```

Helper operations are where the app drives media and features during the session. Leaving comes after them, and cleanup is listed as its own stage after `leaveSession`.